Nested properties in a tool's schema are one sign that a plain tool definition on the Claude API is not enough. Others are a need to validate parameters, a function that must be called with correct types, and an agentic workflow, since a reliable agent cannot be built without guaranteed conformance to the schema. Any of these points to strict tool use. Marking the tool `strict: true` makes Claude's inputs follow the tool's JSON Schema, a guarantee that applies when `tool_use` is the stop reason.